After finishing setup of an MCP tunnel for Claude Enterprise, an operator might notice that the domain saved during setup is incorrect, or that the saved ID is. Neither error is permanent, because the value that setup stored can be changed to the right one. Both cases share one procedure, which is found under the heading Wrong domain or ID.